When an agent moves to Amazon Bedrock (bedrock-runtime) and should keep its status line, the opt-in for the beta travels inside the request body. Progress updates, Claude's short notes between tool calls, are shown only when the beta is sent with every request, and on this platform it's an entry in the `anthropic_beta` array:

```json
"anthropic_beta": ["thinking-display-updates-2026-08-18"]
```

That string, `thinking-display-updates-2026-08-18`, is the required beta header for showing progress updates.